Midway through quarter-end, bookkeeper Aiko hits a case her Claude workflow mishandles: an invoice split across two clients. She works out a fix within the conversation and wants it to hold next time as well.

Anthropic's Complete Guide to Building Skills for Claude recommends taking edge cases and failures met while using a skill back to skill-creator, the skill that helps build and iterate on skills. The guide treats this as iterative improvement and offers an example prompt:

```
"Use the issues & solution identified in this chat to improve how the skill handles [specific edge case]"
```

The prompt draws on the problem and the solution already present in the chat. Aiko swaps the bracket for invoices split between two clients and sends it, so skill-creator can refine her skill using the example she just solved.